Tomás has checked the URL letter by letter, yet his call to approve a colleague's connector request keeps coming back `404`. He suspects a typo in the path and has started trying variations.

The header is the thing to check. Approve Connector Request, part of the Claude Admin API's beta Connectors API, requires `anthropic-beta: ce-connectors-2026-09-16` on every request. Without that header the response is `404`, exactly as if the endpoint did not exist, so nothing in the status code points at the missing line.

```http
POST /v1/organizations/connector_requests/{directory_connector_id}/approve
anthropic-beta: ce-connectors-2026-09-16
```

Tomás adds the header to his shared HTTP client so that each call carries it, retries included. The header does not widen availability: the Connectors API serves Claude Enterprise organizations only, not Claude Platform (Claude Console) organizations or those with HIPAA readiness enabled.